To show how a plain-English content policy can become rules that a program enforces, a worked example needs a policy to start from. The cookbook "Content policy enforcement with Claude", in Anthropic's claude-cookbooks repository on GitHub, includes one for advertising: an invented company, Northwind Media Network, and its "Ad Creative Acceptance Policy". That sample document is stored at `capabilities/content_moderation/data/ad_creatives/policies.md`, alongside the rest of the content moderation example.